**A stored response is not always safe to build on**

That the Claude API saved a response on a message thread (beta) doesn't make it usable. Rarely, output fails to match the schema you supplied, and then its tool calls must not be executed and the thread must not be continued. Apply that rule too if a stream drops on a request with a strict tool or a JSON output format. On models later than Claude 5.5, a mismatch can show up as an `error` event, when part of a strict tool call was already streamed, or as the stop reason `schema_enforcement_failed`.